**Runner minutes, tokens, and subscriptions in GitHub workflows that run Claude**

A team budgeting for Claude in its GitHub workflows has two meters to watch. Time on GitHub-hosted runners counts against the team's GitHub Actions minutes. Model usage is counted in API tokens, which vary with prompt and response length, task complexity, and codebase size. Both are consumed by every run of the Claude Code GitHub Action (`anthropics/claude-code-action`). The authentication method decides where the model usage lands: with an OAuth token it goes to the Claude subscription instead of API billing.